**Q: So my Linux Zoom bot is in the meeting now, great. How do I get it to receive someone's video frames?**

Following the Linux guide in the Zoom plugin for Claude, include `rawdata/rawdata_renderer_interface.h` and `rawdata/zoom_rawdata_api.h` from the Zoom Meeting SDK for Linux. Write a class implementing `IZoomSDKRendererDelegate` with three methods; `onRawDataFrameReceived` is the one handed the frame data. After joining, create a renderer, set a resolution such as 720P, and subscribe with a user ID and `RAW_DATA_TYPE_VIDEO`:

```cpp
#include "rawdata/rawdata_renderer_interface.h"
#include "rawdata/zoom_rawdata_api.h"

class ZoomSDKRenderer : public IZoomSDKRendererDelegate {
public:
    void onRawDataFrameReceived(YUVRawDataI420* data) override {
        // handle the frame
    }
    void onRawDataStatusChanged(RawDataStatus status) override {}
    void onRendererBeDestroyed() override {}
};

// Subscribe after joining
IZoomSDKRenderer* videoHelper;
ZoomSDKRenderer* videoSource = new ZoomSDKRenderer();

createRenderer(&videoHelper, videoSource);
videoHelper->setRawDataResolution(ZoomSDKResolution_720P);
videoHelper->subscribe(userID, RAW_DATA_TYPE_VIDEO);
```